**Claude Code GitHub Action: what a run costs**

The Claude Code GitHub Action, which runs Claude Code inside a repository's workflows, draws on two resources each time it runs. The first is GitHub Actions minutes, since the action executes on GitHub-hosted runners. The second is API tokens, and how many an interaction uses depends on the length of prompts and responses, the complexity of the task, and the size of the codebase. When the action authenticates with an OAuth token, its runs use your Claude subscription and are not charged through API billing.